**`~/tunnel-logs.txt`: naming, time limit and copying**

`~/tunnel-logs.txt` receives the logs that the engineer saves as the first task in a Claude Enterprise MCP tunnel compromise. Each further install or project gets a file name of its own, and the step takes 1 minute at most. Because the files can hold sensitive data, copy each one to a safe system. That copy must not delay stopping the tunnel stack; if it isn't done by then, make it after the stop.